The Anthropic Terraform provider redacts two things in the API requests and responses that it logs under `TF_LOG_PROVIDER=DEBUG`: its own credentials, and every field that the schema marks as sensitive. Redaction doesn't cover everything. A secret can still show up elsewhere, such as in another field or an error message, so check the log before sharing it.